**Why an upgraded Claude model may work harder than the ticket requires**

Extra effort with no gain in correct answers is what dated prompt text can produce after a move to a newer Claude model: wording meant for the older model pushes the newer one to over-work, and the Claude API bill grows. Anthropic measured this on a support-desk evaluation. Cost per ticket rose noticeably when prompts were reused without review, while accuracy stayed flat. Auditing brought the cost down, and one migration gained accuracy too. A project confirms the effect against its own eval, since the published numbers show direction only.